A test plan for a language-school homework helper has a blank row: "online lookup breaks halfway; expected behaviour?" The helper uses `claude-opus-5-6` with web search on the Claude API, and the developer is tempted to intercept the failure and report it back by hand.

Web search is a server tool, one that Claude runs internally instead of handing to the app's code. When a server tool hits an error, such as a network issue, the API puts that error inside the tool's result block. In most cases, Claude then continues with another approach or gives the user an explanation. The developer sends no error result, because `tool_result` blocks with `is_error` set to `true` are for client tools, which the app runs itself.

The row can read: error visible in the result block, nothing sent by the app, and usually a different approach or an explanation. "Usually" belongs there, since this is not guaranteed.